`GET /v1/compliance/apps/sessions/local/{session_id}/messages` returns the transcript of a local session, meaning one that runs on a user's machine, and it is the sole Claude Compliance API endpoint that can answer with the error code `transcript_page_read_limit_exceeded`. The code comes on a 400 `invalid_request_error`, in `error.details.error_code`, and can occur for a page of a very large session.